Three routes change a team's recorded positions: run setup again, edit the CLAUDE.md file by hand, or ask a skill to record a new position. Prompts for such changes come during normal use, since skills flag any output built on a default worth tuning, and `policy-monitor` proposes updates when policy and practice drift apart. This is how the practice profile in the Claude for Legal `privacy-legal` plugin gets better over time.